**Q: I downloaded a chat file from the Claude Compliance API, and the hash in the response header doesn't match the hash in the metadata. Which one do I trust?**

Trust the header. The `md5` field in the file's metadata is the lowercase hex MD5 of the file's preferred downloadable variant, as recorded at upload time, and it is null when no stored hash is available. The download endpoint, `GET /v1/compliance/apps/chats/files/{claude_file_id}/content`, also sets a `Content-MD5` header, which is computed over the exact bytes served. When the two disagree, the header is authoritative. Note the encodings as well: `md5` is hex, while `Content-MD5` is base64 per RFC 1864, so the two strings need a common form before comparison.